**Files API**

The Files API is the part of the Claude API that stores your files. An app uploads a file one time, Anthropic keeps it, and the upload returns a short identifier called a file ID. From then on, every request that needs the file sends that file ID in place of the whole file. A company app that answers questions about an employee handbook, for example, uploads the handbook PDF once and then refers to it by ID in each employee's question. The requests get smaller, although the file's content still counts as input tokens each time.